**Seeing what a tunnel has**

Building an internal dashboard, Farid wants a panel that shows the certificates belonging to each of his team's tunnels. He knows the tunnel identifiers but none of the certificate identifiers, so he needs a call that starts from the tunnel alone.

List Tunnel Certificates, part of Anthropic's Tunnels API, fits that need. It is a `GET` request on a tunnel's certificates path, and the only identifier in the path is `{tunnel_id}`:

```
GET /v1/tunnels/{tunnel_id}/certificates
anthropic-beta: mcp-tunnels-2026-06-22
```

Farid's dashboard makes this request for each tunnel it displays, substituting that tunnel's identifier. The header shown above is required because the Tunnels API is in research preview. For the same reason, the API may change without a deprecation period, which he writes into the dashboard's maintenance notes so that the next owner knows the endpoint is not fixed.